**Which error codes come with a 503 on Claude's `/v1/messages`?**

Four specific codes are listed with HTTP status 503 in the beta reference for the Claude Messages API endpoint `POST /v1/messages`:

- `authorization_check_inconclusive`
- `authorization_check_unavailable`
- `cmek_key_unreachable`
- `storage_not_ready`

Each one appears as the value of `error.details.error_code` in the response body, and that field is what tells them apart. The general HTTP errors that any API method can return are possible too.

When you stream, a 503 status is only returned if the request is rejected before the stream begins. An error that happens later comes through the stream under a status that is already 200, so check `error.details.error_code`, or `error.type` when the error has no code.